# Step Up from Text: Turning a Claude Chat Call into a Vision Call

Developers who already send text to Claude with the Python SDK are one structural change away from sending pictures. The method remains `client.messages.create`, and the difference lies in the user message.

A text-only message sets `content` to a string:

```python
messages = [{"role": "user", "content": "What is the capital of France?"}]
```

To include an image, `content` becomes a list of content blocks, each a dictionary identified by its `type`. One block is `{"type": "image", "source": {...}}` and another is `{"type": "text", "text": ...}`. Here is a full request to `claude-opus-5-6` for a PNG on disk, with the image ahead of the question:

```python
import base64
import anthropic

client = anthropic.Anthropic()

with open("image.png", "rb") as f:
    image_data = base64.standard_b64encode(f.read()).decode("utf-8")

response = client.messages.create(
    model="claude-opus-5-6",
    max_tokens=16000,
    messages=[{
        "role": "user",
        "content": [
            {"type": "image", "source": {"type": "base64", "media_type": "image/png", "data": image_data}},
            {"type": "text", "text": "What's in this image?"}
        ]
    }]
)

for block in response.content:
    if block.type == "text":
        print(block.text)
```

The reply is also a list of blocks, so the loop checks `.type` before touching `.text`.

A base64 source suits this example because the image is a local file. Had the picture been published at a web address, the import and the `with open(...)` lines would disappear, and the image block would simply point to the location:

```python
{"type": "image", "source": {"type": "url", "url": "https://example.com/image.png"}}
```

Everything around that block, including the model, `max_tokens`, the role and the accompanying text block, keeps its shape.